**`inferenceModels` in Code sessions**

`inferenceModels` is a Claude Desktop on 3P (third-party) configuration key that populates the model picker in Code sessions, the sessions that run the app's embedded Claude Code engine. Order matters in this list, because the first entry becomes the default model for new Code sessions. The key is always applied: the app passes it directly to the Claude Code process, and user-level Claude Code settings or a separately deployed `managed-settings.json` cannot override it.